**The values I inherited for a Claude Enterprise MCP tunnel have `setup.skip: true`. Leave it alone when syncing a brand-new Argo CD Application?**

Flip it first. When reused values carry `setup.skip: true`, set it to `false` for the new Application's first sync. The values sit under `helm.valuesObject` in the `source` block, so make the edit there and then sync.

That `true` is the finishing state for Argo CD installs with the **Your own CA** option. If your new install also uses your own CA, set `setup.skip: true` again after the first sync and sync once more; without it, later setup runs can give running pods a certificate that the tunnel doesn't trust.